**Seeing how Claude reached an answer**

A developer sending a hard problem through the Claude API may want two things: for Claude to reason before it replies, and for that reasoning to be readable afterward. One feature covers both needs. Claude first works through the problem on something like visible scratch paper, then produces the final response, and the developer receives the reasoning process alongside the result. The name of this advanced reasoning feature is extended thinking.